**Q: Our users on a third-party Claude Desktop deployment get caught off guard when their sign-in runs out in the middle of work. Can the app warn them first?**

It can, once an administrator tells it how long the sign-in lasts. Claude Desktop v1.14271.0, released 2026-06-18, added the `inferenceSessionLifetimeSec` managed configuration key for third-party (3P) deployments. You set it to the session lifetime of your identity provider, which is the service that your users sign in through. With the key set, users see a reminder to re-authenticate before their sign-in expires.

The value should match the lifetime that is configured in the identity provider, so look that figure up there and carry it into the managed configuration.